**Just joined the MCP Contributor Discord and the channel list is a wall of suffixes. What do -wg, -ig and -sdk-dev mean?**

The names on the Model Context Protocol (MCP) Contributor Discord follow a pattern:

- `#general` is for project-wide discussion.
- `#<name>-wg` is the channel for a working group, one per group.
- `#<name>-ig` is the channel for an interest group, one per group.
- `#<lang>-sdk-dev` is the channel for an SDK, one per SDK, with the language at the front.

Projects that are not SDKs have a channel too, such as `#inspector-dev`. To find the right room, decide whether your topic concerns the whole project, a group, an SDK or another project, then look for the matching name.